**Q: Mod call refused with `the run is past its --max-budget-usd limit`. Will it clear on the next prompt like the turn limit does?**

No. In a `claude -p` run or an Agent SDK session, the budget limit applies to the run's total cost so far. That total keeps adding up when the run takes another prompt, so a retry from your Claude Code mod returns the same reason. The turn count under `--max-turns` resets on a new prompt, but the cost total doesn't.

Start the run with a higher `--max-budget-usd`, or raise the spend limit if the session runs through the Agent SDK. When neither is in your control, have the mod stop making the refused call.